The Agent SDK monthly credit, available starting June 15, 2026, has a different value on each individual Claude plan. Pro subscribers can claim $20 per month. On Max 5x the credit is $100, and on Max 20x it is $200. The amount applies only to Claude Agent SDK usage, including the `claude -p` command in Claude Code, and it refreshes with the billing cycle.